**Where each part of a cached Claude conversation is counted**

Picture the tenth exchange of a chat on the Claude Messages API, with `cache_control` marking the final block of the final message every turn. The history through the previous turn comes out of the prompt cache, the new assistant and user turns get written into it, and the count for the new user message is minimal. In a properly configured setup, the response's usage reports these three amounts as `cache_read_input_tokens`, `cache_creation_input_tokens` and `input_tokens`, in that order.